**I unchecked "Also include the organization’s marketplaces" in a permission policy and the empty list suddenly filled up. Bug?**

That's expected behavior in the Enterprise Admin Console for Claude Desktop 3P. A permission policy sets one group's settings, and with **Also include the organization’s marketplaces** cleared, the group gets only the plugin marketplaces listed in that policy. If the policy's list is empty at the moment you clear the checkbox, the console copies the organization-wide marketplaces into it.

Go through the copied entries and remove the marketplaces that the group shouldn't get. Whatever remains in the policy's list is what the policy gives the group.